"I changed the setting an hour ago, so why is it still running commands without asking?" The question comes from a developer at a genealogy service whose agent is deep into a multi-day project of organizing a family's scanned records.

In Claude Managed Agents (beta), permission policies, the rules for when a tool call may run, live in the agent's `tools` configuration. Updating the agent changes them, but only for sessions created afterward. A running session keeps the toolset configuration that it was created with, so the records project still follows the old policy.

There are two separate actions. Update the agent so that future sessions start with the new policy, such as `always_ask`, which makes each call wait for approval. For the session already under way, update that session's tools.